**`multiagent_20261001` and its three members (Claude Managed Agents)**

`multiagent_20261001` is a type for the `multiagent` parameter of the Claude Managed Agents Create Agent endpoint (`POST /v1/agents`, beta, header value `managed-agents-2026-04-01`). It has three members, and each is switched on or off independently with `"type": "enabled"` or `"type": "disabled"`. `advisor` defaults to disabled, while `subagents` and `workflows` both default to enabled. Any object that the request sends needs its `type` field.

```json
{
  "multiagent": {
    "type": "multiagent_20261001",
    "advisor": {"type": "disabled"},
    "subagents": {"type": "enabled"},
    "workflows": {"type": "enabled"}
  }
}
```